Marcus has the company spec template in his downloads, a good earlier spec on his desktop, and interview notes somewhere else. He wants Claude Cowork to use all three for a new PRD (product requirements document) and to save the result where he can find it.

A working folder handles both needs. Marcus drags the files into one folder on his machine: the organization's PRD template, a recent PRD whose depth he likes, and, optionally, research notes on the problem.

```
Product / prds
  prd-template.docx
  PRD-bulk-export.docx
  saved-views-research-notes.md   (optional)
```

He then points Cowork at that folder, and its name appears in Cowork's chat bar. Cowork reads from the folder while it works and writes the new PRD back to it, so the draft lands next to the template and the example. His prompt can refer to the files by name.